**Recovering from a Claude Fable 5.2 refusal within one API call**

Left unconfigured, a request that Claude Fable 5.2's safety classifiers decline ends there, and no other model is tried. A developer who wants the Claude API to retry the identical request on another model, server-side and within that one call, has to ask for it. The way to ask is refusal fallbacks, a beta feature enabled by the `fallbacks` body parameter together with a beta header such as `anthropic-beta: server-side-fallback-2026-07-01`.